Priya maintains a small open-source library, and most mornings she spends her first hour on chores that she wishes had already been started overnight. She wondered whether a coding assistant could begin work on its own instead of waiting for her to sit down and type a request.

Claude Code's routines are aimed at that wish. The description of the Code w/ Claude 2026 session "Stop babysitting your agents" put it this way: "Routines turn Claude Code into a proactive teammate that reads your repo and opens a PR before you've opened your laptop." A PR is a pull request, a proposed change to a repository. By that account, Claude Code reads the repository and has the pull request open ahead of her arrival. A recording of the session is offered on its page, which Priya can watch to see how routines work.